**My hook script sees most of my environment variables, but `CLAUDE_CODE_OAUTH_TOKEN` and my `OTEL_` exporter settings are missing. Don't Claude Code hooks inherit everything?**

Not everything. A hook process does inherit the parent environment, which is why most of your variables show up, but Claude Code removes some of them. The removed ones include the `OTEL_*` exporter variables and `CLAUDE_CODE_OAUTH_TOKEN`, so what you're seeing is expected and a hook script shouldn't rely on inheriting either.

The token has one exception: hooks from some official Anthropic plugins can get it under a different name, `ANTHROPIC_AUTH_TOKEN`. Other variables can be removed as well, for example when `CLAUDE_CODE_SUBPROCESS_ENV_SCRUB` is set to `1`.